How much clinician time can automated note-writing really give back? A chief nursing officer, watching staff spend hours on charts, wants a figure from a company doing this at volume. Dhruv Parthasarathy, Chief Technology Officer of Commure, supplies one on Anthropic's healthcare solutions page: "With Claude's suite of LLMs, we deliver the quality to automate clinical documentation at scale, saving clinicians millions of hours annually and returning their focus to patient care." LLMs are large language models, here the Claude models. Parthasarathy credits them with the quality that makes automating documentation at scale possible, and he puts the savings at millions of hours a year across clinicians. That figure is Commure's claim about its own product, so the nursing officer should quote it with that attribution.